`voyage-4-lite` offers the lowest latency and cost among the embedding models Voyage AI recommends for general-purpose use. At the other end, `voyage-4-large` gives the best quality, and `voyage-4` sits between them with balanced performance. Embeddings are numerical representations of text for measuring semantic similarity. Anthropic does not supply its own embedding model, so developers building with Claude get them from a provider such as Voyage AI by MongoDB.